**Claude A's recommendations for an overlooked rule, and the retest**

Claude A, the Claude instance that helps refine an Agent Skill, might recommend several changes when a rule in the Skill has been overlooked. One is stronger language, such as "MUST filter" instead of "always filter." Others are reorganizing so that rules are more prominent and restructuring the workflow section. Once the Skill is updated, the developer tests again on similar requests with Claude B, the agent that uses the Skill for real work.